**Q: Am I right that Daniel MacArthur uses Claude Code himself, rather than leaving it to his team?**

Yes. Professor Daniel MacArthur of the Garvan Institute of Medical Research told Anthropic in a Q&A that "Claude Code has completely transformed the way that I work as a scientist and as a leader."

MacArthur listed his own uses of Claude Code. He had built new data visualization portals with it and used it to make sense of complex data sets. It had also helped him learn new topics and bring together information to make better decisions.